**Forty-five members, pages of ten, one loop**

Take an Anthropic organization with 45 members and a Python `for` loop over the Claude Admin API's member list with a limit of 10. The loop visits all 45, because the iterator requests the next page whenever the current one runs out. The number 10 only controls how many users arrive per page. For every member the code can read `user.id`, `user.email` and `user.role`. The call that behaves this way is `client.beta.organization.users.list(limit=10)`.